Two of the Claude models your product uses didn't turn up in the allowed-modes lookup on `bedrock-mantle`, and the AWS account's retention mode on Amazon Bedrock has since been set to `none`. Their status for zero data retention (ZDR) is still unknown, and one success doesn't speak for both. Call each model separately. Whichever one Amazon Bedrock answers for is a model the account can use with ZDR. These calls are the test requests that end the step "Check the models and set the retention mode".